# Too Rarely or Too Often: Two Triggering Faults in Claude Skills

A Claude skill "triggers" when it loads automatically for a user's request. Anthropic's "The Complete Guide to Building Skills for Claude" describes two opposite faults, and it treats both by editing the `description` field in the skill's SKILL.md file.

| | Skill doesn't trigger | Skill triggers too often |
|---|---|---|
| Symptom | It never loads automatically | It loads for unrelated queries |
| Remedy | Revise the description against a checklist | Add negative triggers, be more specific, clarify scope |

**When the skill stays silent.** The checklist asks whether the description is too generic ("Helps with projects" won't work), whether it includes trigger phrases that users would actually say, and whether it mentions relevant file types if applicable. For debugging, the guide suggests asking Claude, "When would you use the [skill name] skill?" It says that Claude will quote the description back, and the author then adjusts the text based on what is missing.

**When the skill intrudes.** A negative trigger is a statement of when the skill should not be used. The guide's example points simple requests to a different skill:

```yaml
description: Advanced data analysis for CSV files. Use for statistical modeling, regression, clustering. Do NOT use for simple data exploration (use data-viz skill instead).
```

Narrowing the subject is the second option: the guide calls "Processes documents" too broad and replaces it with "Processes PDF legal documents for contract review." The third option is to clarify scope, as in a payment skill described as being specifically for online payment workflows and not for general financial queries.

Vague wording appears on both sides, as a suspect when a skill never loads and as a target for revision when it loads too often.